**Two settings for three agent tools in Terraform**

Only two things can be adjusted on an agent's `glob`, `grep` or `read` tool in the Anthropic Terraform provider (anthropics/terraform-provider-anthropic): whether the tool is switched on, and whether its calls are auto-approved or must be confirmed. Neither setting is required. The attributes are named `enabled` and `permission_policy`, and they go inside the tool's entry under `tools.agent_toolset_20260401.configs` in the `anthropic_beta_agent` resource, which represents a Managed Agents agent.

```terraform
tools = [{
  agent_toolset_20260401 = {
    configs = [
      { grep = { enabled = false } },
      { read = { permission_policy = { always_ask = {} } } }
    ]
  }
}]
```